An agency developer, Farid, runs the same terminal commands for several client projects, each in its own workspace. He needs a simple way to say which workspace a given command is for, without working out a different method for each command.

The `ant` CLI, Anthropic's command-line tool, provides the `--workspace-id` flag. Version 1.13.0, released on 2026-06-30, added it as a global flag, meaning it belongs to the CLI as a whole and not to a single command. The flag sets the `anthropic-workspace-id` header on the request. Farid passes `--workspace-id` with the ID of the client's workspace, and changes the value when he switches projects. He should check the version number carefully, since builds up to 1.12.0 (2026-06-09) lack the flag and 1.13.0 is the first `ant` CLI release that has it.